**Q: I put `CLAUDE_CODE_PROXY_RESOLVES_HOSTS` in a Claude Code settings file and it used to work. Now it seems to have no effect. Where is it supposed to go?**

Put it in the process environment. Claude Code 2.1.319, released November 6, 2026, changed `CLAUDE_CODE_PROXY_RESOLVES_HOSTS` so that settings files can no longer set it where the host manages the network. In that kind of setup, define the variable in the environment of the process that runs Claude Code rather than in a settings file.

The restriction was stated specifically for setups where the host manages the network, so check whether that describes yours. Running `claude --version` tells you whether you're on 2.1.319 or later.